**Picking a Claude account for the staging run**

*Hey folks! About to try sign-up from our Claude connector on staging. A teammate already registered there last month, so I figured we'd borrow his Claude account. Good idea?*

Pick a different one if he registered with that Claude account's email address. To check this beta flow, the Claude account has to meet two conditions: its email address has no account on your test server, and it's on the **Test users** list of your test app.

Two more things should be in place before you start. Deploy your changes to the test server, and use a browser that isn't logged in to your product. Then add the test server to Claude as a custom connector as that account.